**I just joined a team and the repo is unfamiliar. Can Claude Code tell me why it makes each change instead of just making it?**

Switch to the Explanatory output style, a built-in set of session-wide instructions in Claude Code. Claude completes the task the same way it would in the Default style, then supplements the work with short explanations of the choices it made. Each one shows up in the conversation in a block labeled `Insight`, placed before or after the code it concerns. Explanatory is designed for your situation, getting to know a codebase, and for any time you want the reasoning delivered alongside the change.